Ravi, a developer at a media startup that runs on Google Cloud, wants to list the jobs in an environment from his shell. He cannot work out where his project and workspace IDs belong, or which token to send.

On Claude Models on Google Cloud (Anthropic managed), the beta List Work Items endpoint is reached through `claude.googleapis.com` and uses Google Cloud credentials instead of the environment key. Both IDs go into the URL, ahead of `/invoke/v1/environments/$ENVIRONMENT_ID/work`:

```bash
curl https://claude.googleapis.com/v1/projects/$ANTHROPIC_GOOGLE_CLOUD_PROJECT/locations/global/workspaces/$ANTHROPIC_GOOGLE_CLOUD_WORKSPACE_ID/invoke/v1/environments/$ENVIRONMENT_ID/work \
    -H 'anthropic-version: 2026-10-21' \
    -H 'anthropic-beta: managed-agents-2026-04-01' \
    -H "Authorization: Bearer $(gcloud auth application-default print-access-token)"
```

The location segment in this URL is `global`. For the bearer token, the shell runs `gcloud auth application-default print-access-token` and inserts the access token that it prints. Ravi fills in the project, workspace and environment variables, keeps the `anthropic-version` and `anthropic-beta` headers, and reads the work items from the response's `data` array.